A pet-adoption site writes animal bios with an SDK-based service and checks it each morning with a hand-written cURL script. After moving from Claude Models on Google Cloud (Anthropic managed) to Claude Models on Google Cloud (Google managed), the developer wonders why one was easy to port and the other wasn't.

With an SDK, the change sits in the client. The Messages API calls made through it stay as they are, with two exceptions. Features that the Google managed offering doesn't support have to go, and a model earlier than Claude 4.6 takes `@` in place of the hyphen before its snapshot date. For Claude Haiku 4.5, `claude-haiku-4-5-20251001` becomes `claude-haiku-4-5@20251001`.

The cURL script has no client to swap. It needs a new URL, new headers, and a new body, so editing only the hostname leaves it unfinished.